Work estimated at "an afternoon" turns into "a week" when the scope of a custom wrapper is allowed to widen. Whoever builds the wrapper also takes on its upkeep, because vendors change API versions with no notice and each change means testing the exposed surface again. That ongoing maintenance is the cost that the custom-connector skill in Claude for Manufacturing attaches to Tier 3 of its access ladder, a scoped MCP wrapper over a documented API.